**Customers are unlinked. How do I get a working operator again?**

*Archived operator, Linked billing app. What's left?*

In Linked billing (beta), the operator service account is the account that bills your linked customers. With every customer unlinked in the Claude Console, continue in this order:

1. Create another service account and its federation rule. The account must be a member of the app's default workspace.
2. Open the app's **Client authentication** tab and click **Change** under **Operator service account**. Select the new account, then click **Change service account**.
3. Make your back end authenticate as the new account, and wait a few minutes.
4. Have each customer link again with their existing user profile.
5. Store the new connection ID and OAuth tokens in place of the earlier ones.